**The `agents` option in the Claude Agent SDK for TypeScript**

The `agents` option, added in version 0.1.0 of the Claude Agent SDK for TypeScript, let developers define subagents inline in code. This enabled dynamic agent creation with no filesystem dependencies. Custom agent definitions grew later: version 0.2.10 added two configuration options to them, `skills` and `maxTurns`. The inline definition feature therefore dates from 0.1.0, while those two settings date from 0.2.10.